**First knob to reach for when Claude overthinks?**

*Too much reasoning on simple requests. System prompt or API setting?*

Start with the setting, which is called effort. In adaptive thinking, where Claude judges per request whether to think and how long, effort is the main control, and each level changes how often and how deeply it thinks. The levels are `low`, `medium`, `high`, `xhigh` and `max`.

Effort is preferred because its levels are calibrated, whereas prompts are sensitive to exact words. Add prompt guidance afterward, if Claude still thinks too much or too little at the level you chose. On Claude Fable 5.2, Claude Sonnet 5.5 and Claude Haiku 5.5, a prompt doesn't reliably reduce thinking, so lower effort there. No level guarantees a thinking block.